**Claude Sonnet 5.6 context: larger limits, retained thinking**

Claude Sonnet 5.6 has a larger context window and a larger output limit than Claude Sonnet 4.5, Claude Sonnet 4 and Claude Haiku 4.5. An application migrating from one of those models also meets a change in what fills the window. Thinking, the model's reasoning, stays in context from earlier turns and is billed as input. Long conversations can cost more as a result.